Each week an agent at a smart-thermostat maker produces a summary of embedded-firmware news, and each week an intern copies the text into the team's Notion workspace by hand. The developer responsible wants the agent itself to reach Notion.

In Claude Managed Agents, the Field monitor quickstart makes that connection by declaring Notion as an MCP server, an external service whose tools the agent can be given. The declaration is an entry in the `mcp_servers` list in the frontmatter of `agent.md`:

```yaml
mcp_servers:
  - name: notion
    type: url
    url: https://mcp.notion.com/mcp
```

The entry has three fields: `name` is `notion`, `type` is `url`, and `url` is `https://mcp.notion.com/mcp`. The template pairs this with a `tools` entry of `type: mcp_toolset` whose `mcp_server_name` is `notion`, and its instructions finish by writing a dated digest page to Notion.